**How soon can I react to a subagent's custom tool call in Claude Managed Agents? Other subagents in my session keep working for ages.**

React when the call itself shows up. The server cross-posts a subagent's `agent.custom_tool_use` event to the primary thread, the session-level event stream, and you can act on each call's outcome as soon as that event arrives. Waiting for `session.status_idle` would tie your response to the other agents. Session status aggregates all threads, and the session goes `idle` only when no thread is `running`. With busy sibling subagents, `session.status_idle` can therefore arrive long after the call was made. A custom tool's result goes back as a `user.custom_tool_result` event with `custom_tool_use_id`. This applies to multiagent sessions in the Managed Agents beta (header `managed-agents-2026-04-01`).